An editor at a home-renovation company is reviewing a very long page on kitchen remodels. Midway through, it mentions the company's separate budgeting guide without inviting anyone to open it, and the page's only quote-request button sits at the top.

Two placement rules in the `content-creation` skill of Anthropic's marketing plugin (knowledge-work-plugins on GitHub) apply. A call to action (CTA) is a prompt asking the reader to take a step. The skill recommends placing one in-line within content when it is contextually relevant, and its example is a mention of a related guide. It also says to "Repeat the primary CTA at the bottom of long-form pages".

The editor would add an in-line prompt to read the budgeting guide where that guide is mentioned. She would then repeat the quote request, the page's primary CTA, at the bottom.